**Letting the Claude API fetch a public image**

If an image is already published at a public address, an application can give Claude the link instead of the file, and the Claude API retrieves the image. A 400 error comes back when the link does not start with `https://`. This method uses `"type": "url"` inside the image block's `source`, with the link in `url`, as in this Python message content:

```python
content = [
    {
        "type": "image",
        "source": {
            "type": "url",
            "url": "https://platform.claude.com/docs/images/vision-example.jpg",
        },
    },
    {"type": "text", "text": "How many birds are in this picture?"},
]
```